To have a threat model steer a security scan, workshop attendees take an existing threat model for a practice app and fix its mistakes about trust. Afterward they watch a demo of what changes when the app is scanned again. Anthropic lists this activity as "Make the threat model drive the scan" in its free virtual workshop "Claude for Security Leaders, Level 2."